`mcp-tunnel` is the install name used in the steps and commands for the Claude Enterprise MCP tunnel stack. If an existing install already has that name, leave it alone, because reusing the name can replace the running stack. Give the new install another name, such as `mcp-tunnel-3`. For the new install only, substitute that name for `mcp-tunnel` in each step and command, both in setup and afterward.